You wrote down your retention values before rolling back self-hosted Claude Managed Agents on Kubernetes, and now idle sessions' `/workspace` files should expire again. Once the release is later than 0.17.x and your usual idle limit has passed since any restore, save the files that matter, because sessions over the limit can lose theirs in minutes. The recorded values go into `dispatcher.retentionDays` in the sandbox values files of the release now running. Each environment needs its own sandbox chart upgrade from that release's archive:

```bash
helm upgrade cma kubernetes/chart --namespace cma -f cma-values.yaml --wait
```